**Q: Coming to Zoom's iOS SDK for the first time. It looks like creating breakout rooms and managing them go through two separate objects. Have I got that right?**

You have. The Breakout Rooms reference in the Zoom plugin for Claude shows two helpers, both taken from the `MobileRTCMeetingService`, which you obtain with `[[MobileRTC sharedRTC] getMeetingService]` after importing `<MobileRTC/MobileRTC.h>`. Calling `getCreatorHelper` returns a `MobileRTCBOCreator`, used for creating rooms. Calling `getAdminHelper` returns a `MobileRTCBOAdmin`, used for managing rooms. The Objective-C setup looks like this:

```objc
#import <MobileRTC/MobileRTC.h>

MobileRTCMeetingService *meetingService = [[MobileRTC sharedRTC] getMeetingService];
MobileRTCBOCreator *boCreator = [meetingService getCreatorHelper];
MobileRTCBOAdmin *boAdmin = [meetingService getAdminHelper];
```